**Custom slash commands in the Claude Agent SDK**

A custom slash command is a predefined prompt template that a user triggers with a short piece of syntax, such as `/budget-impact`. When the user sends the shorthand, it expands into the full prompt stored in the template, much as a keyboard shortcut stands in for a longer action. The feature faces the user only. A slash command adds nothing to what the agent is able to do.

The case for slash commands is repetition. The Claude Cookbook's Python chief of staff agent serves a startup's executives, whose questions recur. Rather than retype a complex prompt each time, a user runs a prompt that someone has already vetted, and the requests become more consistent and standardized.

Each command is a markdown file in the `.claude/commands/` directory, for example `.claude/commands/slash-command-test.md`. The file has two parts. It opens with frontmatter, a block of metadata holding two fields, name and description. The expanded prompt comes after the frontmatter.

A template need not be fixed text, because the prompt can take parameters from the user's query in two ways:

- `$ARGUMENTS` stands for the full argument string.
- `$1`, `$2` and so on stand for positional arguments.

A prompt that treats the user's input as one piece of text uses `$ARGUMENTS`, while a prompt that places separate values in separate spots uses the numbered forms. In the cookbook's test command, the user types `/slash-command-test this is a test`, and the expanded prompt asks the agent to reverse the sentence word by word.